# Design Note: Keeping an All-Day Data-Analysis Session Responsive on the Claude API

**Setting.** Analysts chat with an agent on the Claude API for hours. It queries a warehouse through custom tools, and the conversation keeps growing.

**Tool shape.** Our table-description tool took one ID per call, so broad questions needed many calls. It will accept several IDs and return larger pages. The call count falls, while input tokens rise and the context grows faster, so we will tune page size against both effects.

**History.** We will adopt compaction, a server-side feature in which the model writes a summary that replaces older turns. From then on the model sees the summary rather than the original exchange, so our eval (a scored set of test conversations) will ask about details from early in a session to check recall.

**Who waits for the summary.** Writing it is a generation and takes time. With compaction triggered at a token threshold, the request that crosses the threshold writes the summary first, and an analyst waits through it. Where an on-demand form is offered, we will send a separate background request while the context still has room. That request returns the summary, and no analyst turn is delayed.

**Slow queries.** Repeated schema lookups get a result cache, each tool gets a timeout, and slow tools leave the critical path where the task permits. The full-warehouse scan is a slow custom tool, so we will try async tools, in which the application replies to the call immediately and Claude keeps working while the scan runs.